**Marketplace default installation setting**

The default installation setting of a marketplace is what a plugin inherits when it is created through the Claude Enterprise Plugins API. An installation setting controls who can use an organization-owned plugin. Unless someone has set a default for that marketplace, the inherited value is `not_available`. Choosing a served version is a separate matter: it decides which version members would get, and it does not make the plugin available to them.